**The context window**

The context window is the maximum size of a language model's context, meaning the limit on how much material the model can hold in the current conversation. It is measured in tokens. When the Claude Academy tutorial on context was written, the flagship Claude models could hold up to a million tokens. For a sense of scale, that is about three copies of Moby-Dick.